An integration engineer at a Medicaid managed care plan is preparing a test environment for automated review of authorization requests. Before anyone runs a case, he needs a list of the outside data services to hook up.

The Intake & Assessment subskill of the prior-auth skill in Anthropic's anthropics/healthcare repository names three required MCP servers, the connectors through which it validates healthcare data:

1. The NPI MCP Connector handles provider verification, working from the provider's 10-digit NPI number.
2. The ICD-10 MCP Connector handles validation of diagnosis codes.
3. The CMS Coverage MCP Connector handles coverage policy search and retrieval.

All three are prerequisites, and even the skill's demo mode needs every MCP server connected and operational. CPT/HCPCS procedure codes are handled separately, through a custom MCP connector if one is available and otherwise through WebFetch on official CMS and NUCC sites.